**Annotated template: the results block of a Claude API latency report**

This block closes the choosing stage of a measured latency search, where many speed changes have been weighed on an eval. "Baseline" means the current setup. "Configuration" means a model, effort and thinking choice, taken together with the combination of changes it carries.

```text
Result 1 (no more than today's cost): <configuration + combination>
  Tied with: <list>      Meets target: <yes / no>
Result 2 (within the cost limit):     <configuration + combination>
  Tied with: <list>      Meets target: <yes / no>
Recommendation: <one result>; would change if <condition>
```

**Who may appear.** Only eligible entries. Three tests apply: passing the quality bar under the decision rule written for the search, holding any limit placed on the second wait (a wait tracked in addition to the chosen one), and fitting inside the cost limit per task.

**Result 1.** The eligible entry with the shortest chosen wait among those whose cost per task is at or below the baseline's. It tells the reader what the changes achieve without added spending.

**Result 2.** The entry with the shortest chosen wait among all eligible ones. Its distance from Result 1 is what the additional dollars purchase. If the cost limit is no higher than today's cost, both lines name the same configuration; state that explicitly.

**Tied with.** One of the five decision rules written down after the baseline run picks between tied entries, and the tied set is listed under each result.

**Meets target.** Fill this in only where a latency target was given.

**Recommendation.** Name one result and what would alter the choice. The user makes the decision and may pick a different configuration.